The Beckett plugin, listed in the Claude marketplace, lets Claude work with the information a user keeps in it. According to the listing, "Claude can find and update any of it." That covers notes, tasks and reminders, the calendar, grocery lists, recipes and meal plans, watchlists, birthdays, and habits, so the listing describes Claude both looking items up and changing them.